Running the follow-up review a second time in the Claude Cookbook's scheduled repository reviewer notebook produces a false alarm. The Claude Agent SDK session resumes correctly, yet the output shows `prior_review_id_echoed=False` and a `RESUME-LINK-BROKEN` line, because the Python notebook always compares against run 1 while its prompt asks for the most recent review's id. Scheduled deployments avoid the mismatch, since their comparison point moves forward with each run. The program that records a fresh baseline every time is the recipe's companion script, `scheduled_review.py`.